Per-user extension attributes are the first place the Claude Office add-in looks for configuration; manifest parameters are the fallback. On Anthropic's Entra app, which is the default when `graph_client_id` is unset, the attributes carry only eight connection keys: the gateway URL and token, the Bedrock role and region, the GCP project and region, and the Google OAuth client ID and secret. Any other setting that varies per user needs a bootstrap endpoint.